**The five Anthropic-built finance plugins for Cowork**

Anthropic developed five finance plugins for Cowork and published them in its public finance plugin repository: financial analysis, investment banking, equity research, private equity and wealth management. Each plugin, in Anthropic's description, gives Claude the domain expertise, expected output quality and workflow patterns of a finance function. The set divides into one general plugin and four specialized ones.

The general one is the financial analysis plugin. It covers the baseline workflows that every finance analyst needs, namely market and competitive research, financial modeling, and the creation and quality checking of PowerPoint templates.

The remaining four address workflows specific to key finance functions. Two of them concern deals. The investment banking plugin helps bankers review transaction documents, build comparable company analyses and prepare pitch materials. The private equity plugin is designed for deal sourcing and diligence; using it, Claude can review large sets of documents, extract standardized financial data, model scenarios and score opportunities against investment criteria.

A third specialized plugin, equity research, is meant to speed up research work. Its tasks are parsing earnings transcripts, updating financial models when new guidance arrives and drafting research notes.

The fourth, wealth management, serves advisors. It helps them analyze portfolios, identify drift and tax exposure, and generate rebalancing recommendations at scale.